Your Anthropic API key covers both directions of host-side custom tool traffic in Claude Managed Agents. The orchestrator, your process that executes the tools, holds the session's SSE stream open with that key and receives `agent.custom_tool_use` there. It returns `user.custom_tool_result` through `events.send()` under the same key. Since the orchestrator is a client and not a server, no public endpoint is exposed and nothing unauthenticated is listening.